**I clicked Test setup and my roles denied Anthropic. Should I loosen them?**

*The denials look like a misconfiguration on my side.*

Check two values on each refused request before touching anything: the external ID and the source identity. For an Amazon S3 customer-owned storage bucket in Enterprise Frontier Safeguards (beta), **Test setup** and Anthropic's daily check deliberately send requests in which one of those is missing or wrong. Your IAM roles must refuse them, so those denials are expected and the roles should stay strict.

A refusal is unexpected when the request carried your external ID together with a source identity that the role accepts. That combination might mean an AWS organization policy is blocking Anthropic, so look there next.